A bicycle retailer has one marketer, Tomás, who writes the copy, plans the seasonal pushes, keeps an eye on rival shops and tells the owner each month what paid off. He wonders whether Claude has something ready-made for that spread of work.

The Marketing plugin for Claude covers it. It helps create content, plan campaigns and analyze performance across marketing channels. It also helps maintain brand voice consistency, track competitors and report on what's working.

Tomás adds the Marketing plugin and starts with the commands that ship with it: `/campaign-plan` generates a full campaign brief, and `/draft-content` drafts pieces such as blog posts, emails and landing pages. Where an admin manages plugins, the Marketing plugin may not be available yet; in that case a campaign brief can still be built in Claude Cowork with a plain prompt.